**Reading the text and distance of each BM25 result**

To inspect what a lexical search found, the Python code in Claude Academy's "Building with the Claude API" course prints each result's distance followed by the first 200 characters of its text:

```python
for doc, distance in results:
    print(distance, "\n", doc["content"][:200], "\n----\n")
```

The loop unpacks two values because every item in `results` is a document paired with a distance. Those pairs come from calling `store.search`, where `store` is a `BM25Index` for BM25 (Best Match 25) search whose documents were added as `{"content": chunk}`.